# Porting guide: moving a member script from Claude Console to Claude Enterprise

A script that manages members in a Claude Console (Claude Platform) organization does not need a new API to work with a Claude Enterprise (claude.ai) organization. The Admin API is shared, and the member and invite paths under `/v1/organizations/` are identical. The script needs an Enterprise Admin API key, and these behaviors need review.

**Role values.** In Claude Enterprise, invite creation and role updates can assign only `user` or `managed`. Owner and membership admin are administrative roles, granted in claude.ai organization settings.

**Protected members.** Anyone who holds an administrative role, such as owner or membership admin, is out of the script's reach for edits: the API neither modifies nor removes them. Skip those members in any loop that changes roles or deletes users.

**Single sign-on.** The identity provider may own some of the writes.

| The identity provider manages | Setup | Returns 400 |
| --- | --- | --- |
| Roles | Advanced SSO or advanced SCIM provisioning | Role updates |
| Membership | SCIM provisioning | Member removals |

Reads succeed under every setup, so the reporting parts of the script are unaffected.

**New endpoints.** Group and custom-role endpoints exist only for Claude Enterprise, so the Console version never called them. Creating, renaming, or deleting a group, and adding or removing its members, requires the `write:rbac_groups` scope. That scope has two limits: groups provisioned through SCIM cannot be changed, and custom roles are read-only through the API because they are managed in claude.ai organization settings.